**Why GitHub is dimmed in a shared Claude project**

A Claude project (a workspace whose chats use common background documents) can't take GitHub repository content if it has been shared with other people. The GitHub integration limits this action to private projects, the ones you haven't shared. When you try it in a shared project, the **GitHub** option appears dimmed and displays the words **Only accessible from private projects**.